A lab's simulation assistant sent Claude interim readings from a long run. The response was empty, so the developer omitted it. When newer readings arrived, his code overwrote the old block with them, and the first readings vanished from the conversation.

On the Claude API, that block was a progress update: a late result with `"status": "running"` for an async tool call. Since the response was left out of `messages`, the last `user` message still holds the update, and it can carry only one result for that call. Replacing is correct, but the replacement must contain the output of both results. Its `status` comes from the new result, running or final.

Leftover phrasing such as "so far" needs no cleanup in this case. The API tells Claude a late result's `status`, so those words can remain in the merged block.